The QuickDesign CLI skill lists four wrong defaults for UGC (creator-style) video that Claude should avoid. They are moving from a mid-shot in segment 1 to over-shoulder in segment 2 and close-up in segment 3; prompting "Push in slowly on the speaker"; prompting "Cut to product close-up on the punchline"; and using a different angle of the same person in each segment reference made with `nano-banana-2`, the image edit model. According to the skill, these choices produce a "shot-by-Director-of-Photography" feel that destroys UGC authenticity.